# Design note: a tally of local sessions by app and tag

**Goal.** A small report counts local sessions from the Claude Compliance API by the office app they ran in and by their tags.

**Request.** Each session is fetched by ID. The endpoint takes `anthropic-version`, and `x-api-key` is an optional header. The tool sends a Bearer token:

```bash
curl https://api.anthropic.com/v1/compliance/apps/sessions/local/$LOCAL_SESSION_ID \
    -H 'anthropic-version: 2026-10-21' \
    -H "Authorization: Bearer $ANTHROPIC_COMPLIANCE_API_KEY"
```

**Grouping by app.** The `product_surface` field names the product in which a session ran.

| Group | `product_surface` values |
|---|---|
| Claude for Microsoft 365 | `office_agents/excel`, `office_agents/powerpoint`, `office_agents/word`, `office_agents/outlook` |
| Claude add-ins for Google Docs, Google Sheets and Google Slides | `office_agents/google_docs`, `office_agents/google_sheets`, `office_agents/google_slides` |
| App not identified | `office_agents` |

The last row stays separate because `office_agents` alone may be Claude for Microsoft 365 or one of the Google add-ins.

**Storage type.** The surface is stored as a nullable string and not as a fixed enumeration. The API adds values as its coverage expands, so anything unrecognized is kept verbatim as an opaque value. A `null` means that the surface was not recorded.

**Grouping by tag.** `tags` maps each tag key's text to its value's text, and it describes only the tags sent with the latest retained inference call. The report therefore treats tags as a snapshot, because a tag change becomes visible after the session's next call. The bucket for empty maps is labeled "no tags returned", since it covers both a latest call without tags, such as one made in a project, and an organization whose tags aren't served.